**Why a passing check can mislead right after a Deployment change**

Suppose you edit a setting, run a check immediately, and see it pass. The request may have been answered by an old pod that still holds the previous settings, secrets file, and request hook, since such pods can keep serving until Kubernetes completes the rollout. For this reason, anyone who changes the Deployment of the self-hosted Agent Proxy for Claude Code should hold off on checking the proxy until the rollout has finished.